Administrators who add, change, or retire an organization-provided MCP server don't need users to restart interactive Claude Code sessions. Additions connect on arrival of the updated settings, modified servers are reconnected under their new definition, and retired ones are dropped after the session reads the change. Removal doesn't reach a `claude -p` run in progress, which holds on to the server until it finishes. All of these edits are made to the `managedMcpServers` key in managed settings, supported in v2.1.259 or later.